A product manager tracks all her team's work in Linear. She would like to hand something to an AI agent the way she does with a colleague, by tagging it or making it the assignee, and asks a developer whether a working example exists.

One does. The Managed Agents: Linear quickstart in Anthropic's claude-quickstarts repository is an agent that you can @mention or assign in Linear. Behind it is a Claude Managed Agent.

For the developer, the detail to note is installation. The project installs through Linear OAuth, Linear's authorization flow, with the setting `actor=app`. After that, the product manager has two ways to reach the agent inside Linear: an @mention or an assignment.